Before the summer season, a campground booking site needs a short description of every campsite. Its developer has only ever made calls that return an answer directly and is unsure how a background job fits together from start to finish.

With the Message Batches API on Claude Platform, the work has three stages in the TypeScript SDK (`@anthropic-ai/sdk`): submit, poll, read.

```typescript
const messageBatch = await client.messages.batches.create({ requests });

while (true) {
  const batch = await client.messages.batches.retrieve(messageBatch.id);
  if (batch.processing_status === "ended") break;
  await new Promise((resolve) => setTimeout(resolve, 60_000));
}

for await (const result of await client.messages.batches.results(messageBatch.id)) {
  console.log(result.custom_id, result.result.type);
}
```

Here `client` is `new Anthropic()` and `requests` is an array of objects with `custom_id` and `params`, one for each campsite. The `create` call returns the batch and its `id`. The `retrieve` call reports `processing_status`, and once that reads `"ended"`, `results` delivers the outcome of each request.